**Who writes the `reason` when a Claude API telemetry destination is disabled**

Only the Claude API writes the `reason` of a telemetry destination's disabled state. A caller that disables one of the organization's registered OpenTelemetry destinations has no way to supply a reason of its own. What the caller provides is the `type` of the state and nothing more, whether it is enabling or disabling the destination. The parameter type that expresses this choice is `TelemetryDestinationStateParams`.